**Next steps after the Research Desk workshop**

The Research Desk workshop, Anthropic's Claude Managed Agents exercise in anthropics/cwc-workshops, closes with four suggested extensions. One is outcomes with file-based rubrics for richer grading, for example grading the memo against a checklist the PM maintains. Another is more tools for the head of research agent, or MCP servers with vault credentials for one's own internal data. Self-hosted environments are suggested if filings analysis must run inside one's own network. The last is webhooks in place of the in-process watcher, for production-grade dispatch handling.